Claude for Intune is available for iOS on Claude Enterprise plans and has to be set up before use. It is the one mobile app that keeps working when the Mobile app restriction setting is on Block unmanaged apps, so without it that option leaves users with no mobile app. With Block unmanaged apps selected, users can still sign in to Claude for Intune through their browser. However, links to Claude that open in a browser from Claude for Intune are blocked.